The single measurement against the baseline is what each remaining lever receives in a measured latency search on a Claude API workload, apart from the model, effort and thinking sweep. The baseline is the current setup. Levers are taken in the order given by the workload's profile, and each is measured by the cheapest route that can see its effect. The changes kept so far are not used as the reference, because doing so would let the order of testing decide the verdicts.